Making instant fraud decisions that weigh security against customer experience is the goal of the real-time monitoring design in Anthropic's financial services guide to building autonomous AI agents. Two pieces support it. When a transaction is high-risk, Claude's analysis is set off by AWS Lambda, and the fraud scores that stay current in real time are kept in Amazon DynamoDB.